**I assumed an MCP prompt was just a string of text. What is actually inside each message?**

It is more structured than a string. In the Model Context Protocol (MCP) specification version 2026-07-28, each message in a prompt is a `PromptMessage`. Its `role` indicates the speaker and is either "user" or "assistant". Its `content` is one of five types: text (`text`), image (`image`), audio (`audio`), resource link (`resource_link`) or embedded resource (`resource`). Plain text is therefore only one of the options. A user message with text content looks like this:

```json
{
  "role": "user",
  "content": {
    "type": "text",
    "text": "Please review this Python code:\ndef hello():\n    print('world')"
  }
}
```